A chief operating officer at a mid-sized logistics firm notices that her departments each keep their own documents, and she wants staff to work with an AI assistant that can draw on that company material securely. She asks which offering fits and how to sign up.

Anthropic announced the Claude Enterprise plan on September 10, 2024 for this purpose. The plan is meant to help organizations securely collaborate with Claude using their internal knowledge. Anthropic's reasoning was that teams with more context do better work, and that Claude makes an organization's knowledge easier to share and reuse. The route in was direct: to get started with the Claude Enterprise plan, an organization contacts Anthropic's sales team.